**Q: Can I get the Mythos models through Amazon Bedrock's Messages API?**

Two of them, with conditions. Claude Mythos 5.1 (`anthropic.claude-mythos-5-1`) and Claude Mythos 5 (`anthropic.claude-mythos-5`) are both active on `bedrock-mantle`, the endpoint through which Amazon Bedrock offers Claude's Messages API. Neither is open to every Bedrock customer: availability is limited, and verification is required. Anthropic's support article at `https://support.claude.com/articles/14604842` covers the limited availability.

Claude Mythos 5.2 is a different case. Amazon Bedrock serves that version solely on its other endpoint, `bedrock-runtime`, so you won't find it on `bedrock-mantle`.